**When migrating a Claude agent to the Python tool runner, does my validation code need rewriting? It raises on bad input today.**

The `raise` stays the same. Take a calendar tool capped at 10 attendees. In a hand-written `run_tool(name, tool_input)` dispatcher, the check is:

```python
if "attendees" in tool_input and len(tool_input["attendees"]) > 10:
    raise ValueError("Too many attendees (max 10)")
```

Inside a function decorated with `@beta_tool`, it becomes:

```python
if attendees and len(attendees) > 10:
    raise ValueError("Too many attendees (max 10)")
```

What moves is the responsibility for catching it. A manual loop has to trap the exception and return a `tool_result` block with `is_error` set, the flag that tells Claude the call failed. The tool runner, `client.beta.messages.tool_runner()` in the `beta` namespace, performs that error wrapping internally.